Teams can spend too long debating how something should work before there is anything to try. Anthropic said that for Claude Code it had shifted planning toward PRs and prototypes, with less done in design docs, and that it acted on feedback from the many internal users who tried those prototypes. When a launch is rated low risk by Claude, the team may sign off on its own project security review. This account, published December 17, 2026, is the Run level of the Design stage in "The path to an AI-native SDLC".